Confirming too early is a way to get a 400 error in a Claude Managed Agents (beta) multiagent session. Picture a subagent going idle: its `session.thread_status_idle` event lands on the session-level (primary) stream with IDs in `stop_reason.event_ids`, but the matching `agent.tool_use`, `agent.mcp_tool_use`, or `agent.custom_tool_use` events may still be on their way. A `user.tool_confirmation` sent in that window can be rejected. Trigger your replies from each call's own event on the primary stream instead, answering those whose `evaluated_permission` is `ask`.